Once a Claude Managed Agents (beta) stream has announced a previewed `agent.message` with `event_start`, the reply's text begins to come in small increments. In the example below, the words "Here is the summary" extend content block 0 of the event `sevt_01abc...`:

```json
{"type": "event_delta", "event_id": "sevt_01abc...", "delta": {"type": "content_delta", "index": 0, "content": {"type": "text", "text": "Here is the summary"}}}
```

The block number sits in `delta.index`, the target event in `event_id`, and the event that wraps them has the type `event_delta`.